# Worked Example: Mapping an Office Setup Tool to Zoom Scopes

Suppose a developer plans a Zoom Phone tool for an administrator who is equipping a new office. The developer matches each task to a scope using the classic OAuth scopes reference in the Zoom plugin for Claude (partner-built/zoom-plugin in anthropics/knowledge-work-plugins), which lists the APIs associated with each scope.

**Task 1: prepare devices and rooms.** The tool will sync deskphones, add and update firmware update rules, update a device's provision template, add a Zoom Room to Zoom Phone, assign phone numbers and calling plans to common areas, and add an emergency service location. The reference lists all of these under `phone:write:admin`.

**Task 2: set up call routing.** The same scope covers adding and updating auto receptionists, updating auto receptionist IVR, updating call queue details, deleting a call queue, and adding or deleting group call pickup objects. The developer notes one limit: the delete API for auto receptionists is for non-primary ones.

**Task 3: review and change peering numbers.** For review, `phone_peering:read:admin` is associated with List ported numbers, Get ported numbers details, List peering phone numbers and List carrier peering phone numbers. For changes, `phone_peering:write:admin` is associated with adding, updating and removing peering phone numbers.

**Task 4: manage staff recordings.** Delete a call recording, Update Auto Delete Field and Update Recording Status are the three APIs under both `phone_recording:write` and `phone_recording:write:admin`. The first scope describes the user's own call recordings and the second describes all users' call recordings, so the admin form fits a tool that acts across the staff.